`anthropic-version` and `anthropic-beta` are the two optional headers listed for Retrieve a Telemetry Destination, the Claude API's beta endpoint at `GET /v1/organizations/telemetry_destinations/{destination_id}`. The first, `anthropic-version`, is a string, and example requests set it to `2026-10-21`. The second, `anthropic-beta`, is an array of `AnthropicBeta` values. In curl the version header looks like this:

```bash
-H 'anthropic-version: 2026-10-21'
```